**The `BookList` request, line by line**

`BookList` is a small schema class for a Claude Java SDK structured outputs request, holding one public list of strings. The builder selects `Model.CLAUDE_OPUS_5_6`, sets `maxTokens` to 2048, attaches the class and adds the prompt.

```java
static class BookList {
    public List<String> books;
}

StructuredMessageCreateParams<BookList> createParams = MessageCreateParams.builder()
    .model(Model.CLAUDE_OPUS_5_6)
    .maxTokens(2048)
    .outputConfig(BookList.class, JsonSchemaLocalValidation.NO)
    .addUserMessage("List some famous late twentieth century novels.")
    .build();
```

The second argument to `outputConfig` turns off local schema validation, the check that the SDK makes without sending a request.